**Our Google Cloud project uses VPC Service Controls. I added Anthropic's IPs to an access level, and Claude Tag's BigQuery requests still don't get in. What did I miss?**

An access level based on IP addresses is the wrong tool in this case. In a Google Cloud project that uses VPC Service Controls, that kind of access level doesn't admit requests Claude Tag makes through a BigQuery connection, and the same holds for requests made through a Google Cloud identity. What you need are ingress rules. Add them for whichever route Claude uses, meaning the BigQuery connection in your setup, or the Google Cloud identity if that is how Claude reaches the project.